**One tool call, followed from start to finish**

An agent in Claude Managed Agents (beta, header `managed-agents-2026-04-01`) can be given custom tools, which are operations that your own application implements. Following a single weather lookup shows which party does what.

*Definition.* This Python SDK call declares the tool as an entry in `tools` with `"type": "custom"`, a `name`, a `description` and an `input_schema`. No toolset entry is listed, so the agent has this one tool and none of the built-in ones.

```python
agent = client.beta.agents.create(
    name="Weather Agent",
    model="claude-opus-5-6",
    tools=[
        {
            "type": "custom",
            "name": "get_weather",
            "description": "Get current weather for a location",
            "input_schema": {
                "type": "object",
                "properties": {
                    "location": {"type": "string", "description": "City name"},
                },
                "required": ["location"],
            },
        },
    ],
)
```

*Request.* During a session, the model (`claude-opus-5-6` in this example) determines when to call `get_weather` and with what input. It executes nothing. It emits a structured request, in the same division of labor as a user-defined client tool in the Messages API.

*Optional check.* If the entry also sets `permission_policy` to `{"type": "auto"}`, the server checks every call to the tool, and your application runs only those that are allowed. Java and PHP spell the field `permissionPolicy`; C# and Go spell it `PermissionPolicy`.

*Execution and result.* Your code performs the lookup and returns the result to the session. Send back only the fields needed for the next step, since an oversized response uses up context and makes the important values harder to extract. Where the result identifies something, such as a city, prefer a stable and meaningful identifier like a slug or UUID to an opaque internal reference.